**Keeping a long-running agent connected to your MCP server**

An agent in Claude Managed Agents can need your MCP server for longer than one access token lasts. Anthropic covers this by signing a new JWT that identifies the agent, called a workload authorization grant, whenever the token needs renewing. Because of that, your authorization server must not issue a refresh token. What Anthropic does need is the token's lifetime, so that it can renew ahead of expiry, and the response field that supplies it is `expires_in`. Include it every time. These grants are in beta, and access is granted on request.